**Keeping the chat alive during long jobs**

An estate-sale organizer uploads an inventory to an appraisal app, requests price research on the furniture and on the books, and then wants to talk about signage. In the prototype, the chat goes quiet until all the research is done.

Dynamic workflows in Claude Managed Agents (beta) remove that wait. A workflow is a program that Claude writes to orchestrate many agents, and the server runs it in the background. Context and results move between those agents programmatically, which leaves the main session thread free to communicate with the user. The same thread can check in on one or several running workflows and report progress, so it can discuss signage and then say how the furniture and book research are advancing.

The agent definition `{"multiagent": {"type": "multiagent_20261001"}}` enables workflows by default; Amazon Bedrock does not offer that type.